**Pairing session: explaining a three-level Claude trace in PHP**

A new teammate opened an OpenTelemetry trace from the team's PHP issue digest job and asked why one request to Claude showed up as three nested spans, a span being the record of one operation.

"Which line produced these?" she asked.

Her colleague pointed to the Anthropic PHP SDK call that sends a user message to a session, using the SDK's beta namespace:

```php
$client->beta->sessions->events->send(
    $session->id,
    events: [
        [
            'type' => 'user.message',
            'content' => [['type' => 'text', 'text' => 'Summarize the open issues']],
        ],
    ],
);
```

"The session ID comes first, and the events go in the named `events` argument," he said. "The innermost span is the Claude API's. The SDK span surrounds it, and the outermost one is ours."

"What put the other two under ours?"

"We call the SDK while our own span is active. Calling from inside an application span is how API spans get connected to an application's trace."

She scrolled to the client construction, found only `new Client()`, and asked where tracing had been configured. He opened the startup file, which uses `OpenTelemetry\SDK\Sdk` to register the tracer provider, the object that creates spans, for global use:

```php
Sdk::builder()
    ->setTracerProvider($tracerProvider)
    ->setPropagator(TraceContextPropagator::getInstance())
    ->buildAndRegisterGlobal();
```

"Could that move to the end of the job, next to the reporting code?"

"No," he said. "The provider has to be registered before the first call we want traced, and `send()` is that call."